A logistics company has three agents that call the same internal shipment service. The service tells them apart by a name passed as a tool argument, which any caller could fake. The developer wants a trustworthy answer to the question of which agent is calling.

Agent tokens provide it. They are an optional feature that only self-hosted Claude Managed Agents has. The server sends a short-lived, signed token with an agent's MCP calls, and the receiver uses it to verify the calling agent.

Here the shipment service is the MCP server that receives the calls, so it checks the token instead of trusting the argument. The self-hosted server is its own token issuer: workload authorization grants signed by Anthropic aren't available there, and the server signs a token for each agent.